The Model Context Protocol (MCP) is the open standard for connecting tools to AI applications. Anthropic said on January 26, 2026 that it open sourced MCP to give the ecosystem a universal way to connect tools to AI. In the same announcement it said it was extending MCP further, with MCP Apps, so that developers can build interactive UI on top of it wherever their users are.